**Q: When my Claude Code slash command points at files, what should I watch out for so it holds up in real use?**

A command pulls in a file's contents with the `@` prefix, as in `@package.json`. For these file references, the command-development skill in Anthropic's plugin-dev plugin gives four pieces of advice. Write clear, explicit file paths. Make them relative to the project. Check for existence, so that a missing file is handled gracefully. Finally, when you need to match a pattern of files, consider using the Glob tool.